After the IT team at a translation agency pushed a new connector from its central configuration server, translators were asked to approve a script before it would apply. A test laptop set up from a local file had asked nothing.

That difference is by design in Claude Desktop on 3P. In a `managedMcpServers` entry, which configures one MCP server, two settings require consent: `headersHelper`, the executable that prints HTTP headers, and `headersHelperArgs`, the arguments passed to it. A value that a bootstrap server (a server that returns configuration to the app) delivers applies only after the user approves it, unless machine-scoped device management set that server's address. The `trustBootstrapDelivery` key overrides that default.

A value set in an MDM profile, the local configuration file or the Enterprise Admin Console needs no approval. The team can therefore set the values there, or set the bootstrap server's address through machine-scoped device management.